A hobbyist building a garden-planning agent has been pasting a secret string directly into his Python file and stripping it out before every commit. He would like the code to pick it up without the edit.

The Anthropic SDK and the `ant` CLI both read the `ANTHROPIC_API_KEY` environment variable automatically. To authenticate to the Claude API this way, he creates an API key and exports it in his terminal:

```bash
export ANTHROPIC_API_KEY="sk-ant-..."
```

His Claude Managed Agents (beta) script can then build the Python client with no key argument:

```python
from anthropic import Anthropic

client = Anthropic()
```

The `export` command sets the key for the current shell session only, so he runs the script from that same shell. A new shell needs the variable set as well.